**Newbie question: I see `span.outcome_evaluation_ongoing` in my Claude Managed Agents stream. Do I need to reply to it, or is it a verdict on the agent's work?**

It is a heartbeat, not a verdict. In Claude Managed Agents (beta), you can define an outcome, a goal for the agent to work toward, and the platform evaluates it. `span.outcome_evaluation_start` announces that the evaluation has begun. While it is still in progress, `span.outcome_evaluation_ongoing` signals that it continues.

Like every span event, it is an observability marker for timing and usage tracking, so you can use it to keep an "evaluating" label on screen. The result arrives later, in `span.outcome_evaluation_end`, when the evaluation cycle completes.